**Decision guide: does Atlassian Forge Skills cover your task?**

The Claude marketplace lists a plugin called Atlassian Forge Skills, a skill bundle for Forge app builders that pairs Forge-focused skills with Forge MCP (Model Context Protocol) configuration. The questions below match common needs against what its listing says it does.

*Are you building a connector for Rovo?* The plugin supports building Teamwork Graph connectors, and the listing names two Rovo products that these connectors are for: Rovo Search and Rovo Chat.

*Do you want an app checked before it ships?* Pre-deploy review, meaning a review carried out ahead of deployment, is one of the listed capabilities.

*Has something in your Forge app gone wrong?* Debugging is covered, and the listing's term for it is "systematic debugging".

*Do you need to consult reference material?* The plugin offers lookups via MCP from two sources, the Forge docs and the Atlassian Design System. A question about Forge points to the first, and a question about Atlassian's design system points to the second.

*Is your work on Atlassian Forge at all?* The listing describes the bundle as being for Atlassian Forge workflows and calls its skills Forge-focused, so this is the question to settle before the others. A yes here, combined with a yes to any of the four questions above, means that the task falls within the scope that the listing states.